# Editor's markup: a draft help article on Inference hooks denials

The draft below was written for staff at a Claude Enterprise organization, where Inference hooks let an AI security server allow or deny each governed request before inference. Four sentences need changes.

**Draft:** "The fix is the same in every Claude app."
**Comment:** The steps depend on the app. The fresh starts alone have three names: a new chat in claude.ai, `/clear` in Claude Code, and **New task** in Cowork.

**Draft:** "In Cowork, click **Restart from here** to clear the block."
**Comment:** That action sends the whole message again with nothing changed, so the denied content goes back to the server. Tell readers to edit the denied message instead, and add that this is possible when it is their latest message.

**Draft:** "Editing a Cowork message gets rid of whatever was flagged."
**Comment:** A Cowork edit resends attached files. When the content is in a file, or in an earlier message, the reader should select **New task**.

**Draft:** "In Slack, restart Claude Tag and then tidy up your message."
**Comment:** Reverse the order. The session that `@Claude !restart` creates rereads the messages still in Slack, so it would pick up the denied text again. Suggested wording:

> 1. Edit the denied message. If it is a reply, you can delete it.
> 2. Send the command below, with nothing else in the message, where Claude was answering: in that thread, or at the channel's top level.

```
@Claude !restart
```